Claude Code's question-asking tool shows why custom UI is a reason to give an action a dedicated tool. Claude Code promotes asking a question to a tool so that it can render as a modal, present options and block the agent loop until an answer arrives. Developers building agents on the Claude API can apply the same reasoning to other actions that benefit from their own interface.